About 10 seconds is the normal duration of a full three-attempt download run in the claude-agent-sdk-python build scripts, so a delay of that length is not a sign of a hang. The time comes from real sleeps: jitter of up to 5s, followed by 2s + 4s. The verify skill in that repository records this among its gotchas, attributing the wait to the retry path of `download_cli.py`.